**Q: My monthly summary adds Chat spend to Cowork spend, and the total has been falling since we started the unified Claude rollout. Are people using Claude less? I also add up active users per product for our headcount.**

The drop may come from your formula. In an Enterprise organization, members with access to the new unified Claude experience have their chat and Cowork usage reported under a third line, Chat and Cowork unified. Include that line whenever you total spend, tokens, or messages for Chat and Cowork, or the numbers will seem to fall as members move over.

Headcount needs a different approach. Use the overall active users count rather than adding products together, because one person can be active in more than one product and would be counted more than once.